**Our codebase is pinned to TypeScript 4.7 and upgrading would be a big job. Do we need a newer compiler before we can call Claude through AWS Bedrock?**

You don't. The Anthropic SDK for AWS Bedrock, published as `@anthropic-ai/bedrock-sdk`, supports TypeScript 4.5 or later, so 4.7 is inside the supported range. Only a project on a TypeScript version below 4.5 falls outside it.

The runtime has a separate requirement, which you should check as well. On Node.js, for example, the library supports 18 LTS or later, limited to versions that have not reached end of life (non-EOL). With both conditions met, install it using `npm install @anthropic-ai/bedrock-sdk`.